Did an introductory Claude price turn into a standard one? It did for a model launched at $2 per million input tokens and $10 per million output tokens, a rate first described as lasting through August 31, 2026. The plan had been to move to $3 and $15 per million input and output tokens on September 1, 2026, but that change will not take place. The model is Claude Sonnet 5, whose $2/$10 rate is now its standard price.